The template behind a generated Claude Office add-in manifest comes with the ID of the marketplace install already in its `<Id>` element, so a custom manifest can collide with that ID on upload. Anthropic's claude-for-msft-365-install plugin resolves the collision by having the text inside `<Id>` swapped for a fresh UUID in `manifest.xml`, followed by another validation run. The symptom that calls for this edit is the Microsoft 365 Admin Center message "An add-in with this ID already exists".